An engineer replays captured conversations against the Claude API on Claude Fable 5.2 and sees that no thinking blocks were dropped by the preserved-thinking check. It is tempting to conclude that the application never rewrites earlier turns. That conclusion has to wait until the count of replayed thinking blocks has been read, since a capture without any would look just as clean. The same look at that count comes first on each later run too, following the rule to suspect the test slice before the harness.